**Q: We run remote MCP servers across several machines and keep hitting questions about dropped connections, picking up where we left off, and whether messages arrive in order. Is there a group in the MCP project that thinks about this?**

Yes, the Model Context Protocol (MCP) Transports Working Group has scalability and reliability in its scope. Your dropped connections fall under reconnection and error handling, picking up again is resumption, and message order is part of the delivery and ordering guarantees that a transport binding offers. The same area includes transport-level connection management, resource efficiency, multiplexing, and load distribution, the last of which bears on your multi-machine setup. Application-level delivery semantics for events are a separate matter, owned by the Tasks and Events WG.